`copyOnSelect` is a Boolean global config key in Claude Code, `true` by default. It copies text to your clipboard automatically when you finish selecting it with the mouse in fullscreen rendering or agent view. With `false`, selecting text leaves the clipboard unchanged, and you copy the selection with a keyboard shortcut instead. The key appears in `/config` as **Copy on select** while fullscreen rendering is on, and it is saved in `~/.claude.json`.

```json
{
  "copyOnSelect": false
}
```